**A three-sentence pattern for telling Claude when to use an agent**

Three sentences convey when a Claude Code plugin agent should run. One states the conditions, one briefly summarizes typical triggers in prose, and one refers the reader to the fuller scenarios under "When to invoke" in the agent's Markdown body:

```
Use this agent when [conditions]. Typical triggers include [scenario 1 in prose], [scenario 2 in prose], and [scenario 3 in prose]. See "When to invoke" in the agent body for worked scenarios.
```

Anthropic's agent-development skill, part of the plugin-dev toolkit, requires all three elements and gives this pattern as the format for the agent's `description` field.